Budgeting for a furniture-auction catalog, a developer faces 8,000 lot descriptions, each needing a provenance lookup on a remote tool server. She has been looping over single requests because she assumed bulk jobs either couldn't make lookups or would charge extra for them.

The loop isn't needed. Requests to the Message Batches API can include `mcp_servers`, the parameter of the MCP connector, a beta feature that connects Claude to remote Model Context Protocol (MCP) servers. MCP tool calls made through the Batches API are priced the same as MCP tool calls in regular Messages API requests.

One check belongs before submission. If an organization admin has turned off **Allow access to the MCP connector** in the Claude Console, every request in the batch that includes `mcp_servers` gets an `errored` result. That setting defaults to on.